`with_raw_response`, `LegacyAPIResponse` and `_legacy_response` together cover raw-response handling in an upgrade from 0.x to 1.x of the `anthropic` Python SDK. The first string finds the call sites that request a raw response. The second and third find type annotations and imports of `LegacyAPIResponse`, a class removed in 1.x.

```bash
rg -n -F "with_raw_response" src/
rg -n -F "LegacyAPIResponse" src/
rg -n -F "_legacy_response" src/
```